Event planners using a conference-agenda builder have three requests. They want to watch the agent arrange talks as it works, change its direction when a keynote speaker cancels, and be asked when it needs a decision from them. The developer had sketched a separate mechanism for each.

Claude Managed Agents (beta, header `managed-agents-2026-04-01`) handles all three through events, which is how an application communicates with a session:

1. **Follow.** The app opens a stream on the session and receives real-time updates on the agent's work.
2. **Direct.** The app sends events to the session, and this includes interrupting or redirecting it while it is running.
3. **Answer.** When the session pauses for input, the app responds.

For the agenda builder, the live view reads the stream, the cancellation becomes a sent event, and the decision prompt appears when the session pauses.